**How to add DeepIP to Claude**

The DeepIP connector links Claude to DeepIP, an AI patent intelligence platform, so that Claude can search and retrieve from patent and IP-legal sources. In the Claude marketplace on claude.com it carries the tagline "Patent search, file history, and litigation tools." Setup uses a Model Context Protocol (MCP) URL and a DeepIP account.

1. **Choose the URL for your region.** DeepIP gives two MCP addresses:

   ```
   United States: https://app.deepip.ai/mcp
   Europe:        https://app.eu.deepip.ai/mcp
   ```

   The two differ only in the `eu.` segment that the European host name contains.

2. **Add it as a custom connector.** Enter the matching URL in Claude as a custom connector.

3. **Sign in.** After adding the connector, sign in with a DeepIP account.

Once these steps are done, the material within Claude's reach includes more than patent documents. The connector also covers the examination guidelines and manuals of intellectual property offices. The DeepIP listing names three: the MPEP (Manual of Patent Examining Procedure), the EPO Guidelines from the European Patent Office, and material from the UKIPO, the United Kingdom's intellectual property office.

Two further addresses appear in the marketplace listing for anyone who wants to read more before or after connecting. Product documentation for DeepIP is at https://docs.deepip.ai/, and the DeepIP privacy policy is at https://www.deepip.ai/privacy-policy.